Before tax season, an accounting firm reviews its bookkeeping reconciliation agent. The main model has a token allowance for each job and a priority capacity commitment, and the team assumes the stronger model it consults falls under both.

Neither carries over with the advisor tool (beta, header `advisor-tool-2026-03-01`), where an executor model consults an advisor model during generation.

- **Task budget:** a task budget applied to the executor is not drawn down by advisor tokens. To limit advisor output in the Messages API, set `max_tokens` on the advisor tool definition.
- **Priority Tier:** it applies model by model. A commitment on the executor model leaves advisor calls uncovered, and they run at Priority Tier only when the organization also holds a commitment on the advisor model.

The firm should plan the advisor's spend separately, using the `advisor_message` entries in `usage.iterations`, and check which models its commitments name.